**Q: Our signup form doesn't always capture everything, so I was going to send filler values in `external_user_details` and blank them out later. Any harm with Claude API user profiles?**

Yes, because blanking them out isn't possible. On a user profile, the record that attributes API traffic to one end customer, a value in `external_user_details` can be swapped for a different value later, but it can never be cleared. A placeholder would remain until you had something to overwrite it with.

Omit whatever you don't know. If signup didn't capture the customer's country, for example, create the user profile without `country`. The fields in `external_user_details` are all optional.